`preferredNotifChannel` is the channel through which Claude Code's agent view began sending notifications in v2.1.198. A notification went out when a background session needed input, finished, or failed. Agent view, the research-preview screen for sessions that run without a terminal attached, also began firing the `Notification` hook in that release, with one of two types:

```
agent_needs_input
agent_completed
```